# Questions and answers: what each Managed Agents host list leaves open

Claude Managed Agents (beta) has host lists on vault credentials, on environments (`allowed_hosts`) and on the `web_search` and `web_fetch` tools (`allowed_domains` and `blocked_domains`).

**Does naming a host on a vault credential let the sandbox connect to it?**
No. An environment variable credential's `networking` setting governs where the real secret replaces its placeholder. Access to the host must come separately from the environment. These credentials are not available with self-hosted sandboxes.

**Is `unrestricted` safe on a credential if the environment is `limited`?**
It sends the real secret in requests to any host the environment lets the sandbox reach. The recommended value is `limited` with the key's exact hosts. Because responses are not redacted, avoid wildcards, shared-hosting domains and hosts that echo request headers.

**Does `allowed_domains` open a site that the environment excludes?**
Not in a `limited` environment. If an enabled web tool has an entry outside `allowed_hosts`, creating the session fails with a 400 error, and a session update adding the entry fails the same way. The exception is a session that a deployment starts through its schedule or a manual run. That session is created, and the tool gets nothing from the excluded hosts.

**Does an allowlist on `web_search` keep queries from the search provider?**
It does not. The query still goes to the provider. The list confines results to sites you trust for accuracy, and since results include page text, it limits which sites' text the agent reads.

**Can `blocked_domains` replace an allowlist?**
Not for security. Only the listed hosts and their subdomains are blocked, while a mirror, cache, web archive or unlisted related domain can still supply identical content. Name trusted hosts in `allowed_domains`.